To check whether spans are reaching an Anthropic OpenTelemetry destination, three values are available. The time of the latest success is `last_success_at`, which stays null until something is delivered successfully. The latest failure is recorded as a message in `last_error` and a time in `last_error_at`, and these are null as long as no delivery has ever failed. The Anthropic Terraform provider groups the three under `delivery_health.traces` in its `anthropic_beta_telemetry_destination` data source.